**Briefing: the errors that block a sign-out in the beta organization Users API**

Sign Out User (`POST /v1/organizations/users/{user_id}/sign_out`) is the Claude platform endpoint that signs an organization member out of Claude. The beta organization Users API documents six error codes for refused sign-outs, divided between two HTTP statuses.

*HTTP 400, two codes.* With `cannot_sign_out_primary_owner`, the target is the organization's primary owner. No API key or token can sign that person out, so switching credentials does not help. With `cannot_sign_out_self`, the target is the very user to whom the calling API key or token belongs.

*HTTP 403, four codes.* These are `cannot_sign_out_managed_member`, `cannot_sign_out_membership_admin`, `cannot_sign_out_owner` and `cannot_sign_out_privileged_member`. The first shows the contrast with the primary owner case. It is returned when the member holds the `managed` role and this particular API key or token cannot sign them out, and its error message names the keys and tokens that can.

*Reading the code.* Every one of the six errors carries a `details` object, and that object contains the `error_code` string. Each error has its own type for the object, such as `BetaCannotSignOutSelfErrorDetails`, `BetaCannotSignOutPrimaryOwnerErrorDetails` and `BetaCannotSignOutOwnerErrorDetails`. The `details` object of type `BetaCannotSignOutSelfErrorDetails` holds this field:

```json
{
  "error_code": "cannot_sign_out_self"
}
```

Because two errors share status 400 and four share status 403, the status alone does not identify the reason for a refusal. The `error_code` string does.